# Worked example: one workspace, two telemetry destinations

An organization uses the Claude API's beta Telemetry Destinations endpoints and has registered two OpenTelemetry destinations, A and B. Destination A is enabled and already covers workspace W. Destination B is an enabled `include` destination, so it has a workspace list, and the administrator wants B to cover W as well.

**Adding W to B's list.** The administrator sends one request, with B's ID as `{destination_id}` and W's ID as `{workspace_id}`. This endpoint adds a single workspace to a destination's workspace list.

```
POST /v1/organizations/telemetry_destinations/{destination_id}/workspaces/{workspace_id}
```

**Confirming the entry.** Next the administrator lists B's workspaces. Entries come back with the newest first, so the entry just added for W leads the list.

```
GET /v1/organizations/telemetry_destinations/{destination_id}/workspaces
```

**What A and B receive.** Destination A needs no change. The API allows several destinations to cover the same workspace, and each one gets the workspace's spans while it is enabled. With A and B both covering W and both enabled, W's spans go to both.

**Adjusting B's trace settings later.** The administrator updates B with `POST /v1/organizations/telemetry_destinations/{destination_id}` and sets one field of `BetaTelemetryDestinationTracesParams`, the object that carries trace settings in a create or update request. The fields left out of this update keep their stored values. Had the same fields been omitted from the create request that registered B, they would have taken their defaults.